**Skills (Claude)**

Skills are custom instructions that extend Claude's capabilities for specific tasks or domains. That is the definition in Anthropic's guide "How to create Skills: Key steps, limitations, and examples," dated November 19, 2025. An author creates a skill by writing a file named SKILL.md, and in doing so, the guide explains, teaches Claude how to handle specific scenarios more effectively.